**Q: Signed in with `ant`, but I want to test the Claude API with raw curl. How does curl get the credential?**

You supply it yourself in an `Authorization` header. The Claude SDKs and the `ant` CLI discover the stored access token automatically, while cURL needs this option added to every request:

```bash
-H "Authorization: Bearer $(ant auth print-credentials --access-token)"
```

The shell runs `ant auth print-credentials --access-token` first and substitutes its output, so the request carries the token from your `ant auth login` session as a bearer token. It acts as you, in the workspace you selected at sign-in.

Keep the command substitution in each request, since the token is short-lived and the command renews it when it has expired or is close to expiring.